**Looking up and checking team documents from Slack**

A question about a policy, a runbook or an earlier decision can be put to Claude in Slack, and its reply names the source of the answer. Reviewers in ops or compliance, or anyone working from set criteria, can also have Claude compare documents with a policy or checklist and report findings item by item. Both tasks need Google Drive, Notion or Confluence linked to the channel. Claude Tag calls them "Find answers in your docs" and "Review documents against a checklist".